**Where to send requests for a customer who doesn't have EFS**

Not every end customer of a platform has Enterprise Frontier Safeguards (EFS, beta), and those who lack it need a different Google Cloud project for their requests. The platform's own calls to Claude belong elsewhere too. The reason is a refusal rule on Claude Models on Google Cloud (Google managed): for the models that EFS covers, a request without an active user profile is turned away when it is sent through the platform's EFS project.